The platform lead of a video game studio uses Claude to draft dialogue for side characters and wants the studio's Claude Platform workspaces encrypted with a key the studio holds. She has spent an afternoon searching the Claude Console for a switch that enables this, and has found none.

The feature she wants is customer-managed encryption keys (CMEK). An organization's Anthropic account team turns CMEK on, so her next step is to contact that team.

One symptom of CMEK being off shows in the Claude Console. After she selects **Organization** from the dropdown menu at the top of the Data retention page, the **Encryption keys** section is missing. A role that doesn't include the section produces the same symptom, so her role is worth checking as well.